Container data produced by programmatic tool calling is retained for up to 30 days. Programmatic tool calling is the Claude API feature in which Claude writes code that invokes a developer's tools inside a sandbox, and it is built on the code execution infrastructure, using the very same sandbox containers. The retained data includes execution artifacts and outputs. The feature needs the code execution tool at version `code_execution_20260120` or later, and it is not eligible for zero data retention.